An operations engineer runs a nightly job that keeps Slack channels matched to a list of Claude Tag Bundles. Before every attach call she was checking her own notes to see whether the pairing had been made on an earlier night, worried that a repeat would cause trouble. The beta Attach Bundle endpoint of the Claude API (`POST /v1/organizations/claude_tag/bundles/{bundle_id}/targets`) handles the repeat itself. When the Bundle is already attached to the Slack channel or workspace named in the request, the endpoint returns the Bundle Target that already exists, meaning the record of that Bundle attached to that channel or workspace. Her job can send the same request each night and read the existing record from the response.